**Q: A team moved departments, so I changed its project's `cost_code` mid-month. I assume the whole month now bills to the new code?**

It doesn't. In the Usage and Cost Analytics API's beta reports by project and project tag (Claude Enterprise), usage counts toward the value that the claude.ai project had when the usage occurred. Work done before your change stays under the old code, and later work goes under the new one. Setting a tag for the first time or removing one behaves the same way: earlier usage doesn't move.

These reports also read only the project's own tags. Usage outside a project has no tag value in them, even when its chat or session carries a tag.